A silent duplicate contact can show up when one person's email address is written with different capitalization. Suppose a business owner already has `sarah.lin@acme.com` on file, a search for `Sarah.Lin@acme.com` finds no match, and a second record gets created. The cause, as described in the gotchas reference for Anthropic's `crm-autopilot` skill (small-business plugin), is that HubSpot deduplicates only when emails match exactly. That document lists the case because such a duplicate ruins the owner's confidence in `crm-autopilot`.